`local-security.md` is a reference file of the `build-mcpb` skill, part of the `mcp-server-dev` plugin in Anthropic's `anthropics/claude-plugins-official` GitHub repository. It covers security hardening for local MCP servers. The skill packages such servers as MCPB bundles, which ship a local stdio server together with its runtime. The file opens with a warning that MCPB provides no sandbox. An MCPB manifest has no `permissions` block, and the platform enforces neither filesystem scoping nor a network allowlist on the packaged server.